**Briefing: QuickBooks Payroll in the payroll-prep skill**

*Standing.* Payroll-prep, a skill in Anthropic's small-business plugin, regards QuickBooks Payroll as a first-class source of payroll data and not as a fallback.

*What it supplies.* The roster is complete, with pay type, rate and frequency, employment status and PTO policy balances for each employee. The pay schedule is available too, as is the last completed run with per-employee gross pay, hours and tax lines. Records note where hours came from a timesheet.

*What comes first.* Step 1 of the skill settles the period's start and end dates, the pay date and who is in the run, with attention to mid-period hires, terminations and leave. A period that straddles a month end is easy to get wrong, and the error duplicates or skips a week of someone's pay.

*Reading the roster.* An active flag alone does not place someone in the run. Employment status is a separate field, and an active employee can be not-on-payroll or on paid leave, so both are read. An employee may carry a dozen or more pay rates, most with zero hours. Totals use the rate with hours against it, whichever rate is listed first.

*Known defect pattern.* The skill separates an empty source, which is a data gap, from a self-contradicting one, which is a tool defect. Its example has `qbo_payroll_get_company_payroll_readiness` returning `has_employees: false` and `run_payroll_ready: false` while `qbo_payroll_get_employees` returns a `total_count` of 50 for the same company. Both cannot be true. The employee list becomes the roster because it is the call that returned rows. No run is staged while readiness says not ready, the owner is told both numbers in one line, and the outcome is a validated run sheet that the owner keys into QuickBooks Payroll.